Proactive monitoring of regulatory change in Anthropic's claude-for-legal repository is the job of the `regulatory-legal` plugin, which, if installed, watches feeds and starts a gap analysis automatically whenever something relevant changes. The analysis it triggers also exists in manual form, which watches nothing by itself and runs only after a user directs it at a particular change. That manual version is the reg-gap-analysis skill of the ai-governance-legal plugin.